**A size check that fails while an async result is marked running**

To decide when to summarize, an application can measure its conversation before sending it to Claude. If that measuring request includes the `compaction` parameter from the on-demand compaction beta (`compact-2026-09-04`), the parameter normally has no effect. A 400 error results only when the `messages` also hold an async tool's `tool_result` block with `status: "running"`. This single exception aside, `compaction` is disregarded by the Claude API's token counting endpoint.